**The invalid template check (email-agent demo)**

The invalid template check handles a request for an action template that doesn't exist in the email-agent demo of the anthropics/claude-agent-sdk-demos repository. A template is a TypeScript file exporting a `config` and a `handler` for a one-click chat action. Under the Actions Specification (v2), the check returns a failed result whose message names the missing `templateId` and then lists the valid template IDs, separated by commas:

```typescript
if (!template) {
  return {
    success: false,
    message: `Template "${templateId}" not found. Available templates: ${availableIds.join(", ")}`
  };
}
```